Adding fiat values and on-chain balances to a list of TRES Finance reconciliation gaps takes a second query. Claude collects every ID left in the filtered gap results and sends them with currency `"usd"` and a limit of 200. The IDs must be declared as `$ids: [String]`, since the `id_In` argument does not take `[ID]`. The call is:

```graphql
assetBalance(id_In: $ids, limit: $limit, currency: $currency, excludeUnderDelegation: true)
```

This enrichment is Step 2 of `tres-recon-gaps`, a skill in the TRES Finance plugin for Claude Code.